A unit of work in a self-hosted environment is represented in the Claude API by a work resource. After a successful metadata update on such a work item, sent to the beta Update Work Item endpoint (`POST /v1/environments/{environment_id}/work/{work_id}`), the response body is that resource. Its type name in the API is `BetaSelfHostedWork`.